# The three values of `deploymentMode` in Claude Desktop

Claude Desktop can run in two ways. Claude Desktop on 3P (third-party inference) runs on the inference provider or bootstrap server named in the organization's configuration. In standard Claude Desktop, users sign in to claude.ai. An administrator who wants to stop users from switching a device between the two sets `deploymentMode` in the managed source, such as an MDM profile or registry policy. The key requires Claude Desktop 4.16336.0 or later.

**`3p`** makes the app use the connection that the managed source sets, for example an inference provider or bootstrap keys. The sign-in screen no longer offers **Or sign in with Claude.ai**. The value depends on a connection being present: if the same managed source gives the app nothing to connect to, the app opens standard Claude Desktop. Keeping users away from claude.ai sign-in therefore takes both the value and a connection in that source.

**`1p`** always runs the app as standard Claude Desktop. Inference provider keys and bootstrap keys are ignored.

**`any`** is equivalent to leaving the key unset. Where users can switch, the two modes share some data on the device.

Both restrictive values have two side effects. Under `3p` or `1p`, a user can't move the device to an Enterprise Admin Console organization, and the app neither offers nor accepts the Claude API account sign-in. An organization that wants to permit the move, but only to itself, sets `forceLoginOrgUUID` instead.

Two parsing rules complete the picture. The app ignores `deploymentMode` when it arrives in a bootstrap server's response, so the key has to be in the managed source. A misspelled value is treated as `3p`.